When work on a Zoom Virtual Agent Android integration reaches Contact Center mobile scope, the partner-built Zoom plugin for Claude points to its `contact-center/android` skill. Product-level patterns are directed to the parent virtual-agent skill instead. Both links appear under the Chaining heading of the plugin's skill for Android WebView integration, `virtual-agent/android`, in Anthropic's knowledge-work-plugins repository.